An oral-history project estimates request sizes with a helper that assumes three quarters of a word per token, a ratio chosen when the transcripts went to Claude Opus 4.5. After testing Claude Opus 5.6, the developer sees that the helper's estimates run low.

The cause is a tokenizer change. A tokenizer splits text into tokens, and the current one was introduced with Claude Opus 4.7. Models before it, Claude Opus 4.5 included, fit about 750k words in 1M tokens. On the current tokenizer, 1M tokens holds roughly 555k words, or 2.5M Unicode characters.

For a 100,000-word interview collection, these approximate ratios give about 133,000 tokens on the older tokenizer and about 180,000 on the current one. The helper should keep two ratios and select by model, treating both as rough estimates.